# Configuration convention: how routes set effort on the Claude API

This convention applies to services that use prompt caching, where the Claude API reuses a request's prefix only if it is unchanged.

**Rule 1: one effort value per route.** For caching, a change to the top-level `output_config.effort` between requests counts the same as a change to thinking parameters. It always invalidates the messages cache, and on models that render the thinking configuration ahead of tools and system it invalidates those caches too.

**Rule 2: thinking stays on or stays off.** Toggling it costs the messages cache on all models. Whether a model preserves previous-turn thinking blocks is a different question and gives no exemption.

**Rule 3: writing the default explicitly is allowed.** The API treats a model's default effort, sent explicitly, as equivalent to omitting the field. Adding it to a config file for clarity causes no cache loss.

**Rule 4: mid-conversation changes go in a message.** When a long conversation needs a different effort, leave the top-level field alone and append a system message whose content array is empty:

```
{"role": "system", "content": [], "output_config": {"effort": ...}}
```

Send the `mid-conversation-output-config-2026-07-01` beta header. The supported models are Claude Fable 5.1 and 5.2, Mythos 5.1 and 5.2, Opus 5, 5.5 and 5.6, Sonnet 5.5 and 5.6, and Haiku 5.5, the last with thinking on only.

**Rule 5: check the effort list separately.** Support for other mid-conversation forms does not imply support for this one. Claude Opus 4.8, Claude Fable 5 and Claude Mythos 5 accept mid-conversation system messages and `tool_addition` / `tool_removal` blocks, yet none of the three is listed for the effort message. Routes on those models follow Rule 1 only.